If the same address appears twice on the same network in one batch of wallets for Tres Finance, neither copy is let through: both rows with the matching `(identifier, parentPlatform)` pair become errors. Rows whose address plainly belongs to another chain are flagged too, such as a Bitcoin address under ETHEREUM or a `0x...` address under SOLANA. Claude runs these mismatch and within-batch duplicate checks as part of on-chain validation in the `tres-wallets-upload` skill from the TRES Finance plugin for Claude Code.